**Intercom cookies on Anthropic websites**

`intercom-device-id-#######`, `intercom-id-#######` and `intercom-session-#######` are third-party cookies that Intercom sets on .anthropic.com and .claude.ai. The first serves functionality and security and has a lifespan of 9 months. The other two serve support preferences and last 1 week each. Anthropic classes all three as necessary cookies, which provide basic functionality of its Services and cannot be refused.